**Who was on the other end of a message between agents?**

For any message passed between threads in a Claude Managed Agents (beta) multiagent session, the event gives the counterpart as both a thread id and an agent name. When the message is outgoing, the recipient is in `to_session_thread_id` and `to_agent_name`, on `agent.thread_message_sent`. When it is incoming, the sender is in `from_session_thread_id` and `from_agent_name`, on `agent.thread_message_received`. What was said sits in a field named `content` in either case.